**Why order matters in the Zoom Electron Meeting SDK lifecycle**

The Zoom plugin's Electron Meeting SDK lifecycle guidance explains why its steps come in a set order: "Controller operations before successful auth or join usually fail or no-op." A no-op is a call that does nothing. Accordingly, the sequence recommended by this partner-built Claude plugin authenticates with an SDK JWT and joins or starts the meeting first, and only then binds the controllers for audio, video, participants, chat and share.